The status line in Claude Code, the customizable bar at the bottom of the interface, runs locally and does not consume API tokens. It is produced by a shell script that you configure: Claude Code hands the script JSON session data on stdin and shows what the script prints. Displaying context usage, session cost or git status there uses no API tokens.